**Same schema, two model generations: one debugging checklist?**

*One service calls `claude-sonnet-5-5`, another calls `claude-opus-5-6`. I assumed structured outputs fail for identical reasons on every Claude model, so I planned a single runbook.*

That assumption needs one adjustment. Some causes of structured outputs problems differ on Claude 5.5 and earlier models, and enum values with different capitalization are one example. Have the runbook begin by noting which model produced the response, with a branch for Claude 5.5 and earlier. That branch also gets an extra step for overly complex schemas, which is reducing optional parameters.

The stop-reason rule belongs in the shared part: parse JSON output only on `end_turn`, and a strict tool's input only on `tool_use`.